Entity-level controls that are effective may reduce the extent of testing needed for process-level controls, according to the `audit-support` skill in Anthropic's finance plugin (`anthropics/knowledge-work-plugins`). These are broad controls that operate at the organizational level and affect multiple processes, for example the internal audit function or management monitoring of control effectiveness. The skill words the reduction as a possibility, and it also says that entity-level controls typically cannot replace process-level controls in SOX 404 compliance.